Before an engineer on Claude Platform on AWS asks for more throughput or a larger spend cap from the Claude Console, three permissions need checking. The engineer must have the Console's Admin role, the IAM action `ListAccountRateLimitIncreaseRequests` and the IAM action `CreateAccountRateLimitIncreaseRequest`. With those in place, the request goes through the Rate limits page. The button to look for on this platform is **Request higher limits**, not **Request tier increase**.